A researcher named Ibrahim leaves Claude Code cleaning up analysis scripts while he teaches. He wants it to decide most things without him, and when it hits something that would need his approval, he wants it to skip that action instead of sitting idle until class ends.

Two Claude Code settings together do this. He puts them in `~/.claude/settings.json`:

```json
{
  "permissions": {
    "defaultMode": "auto",
    "denyInsteadOfPrompting": true
  }
}
```

`defaultMode` set to `"auto"` starts sessions in auto mode, where a background classifier checks actions such as shell commands against his request. `denyInsteadOfPrompting`, which requires v2.1.319 or later, denies whatever would still fall back to a prompt. The user file is the right place: `auto` doesn't take effect from project or local settings, and a repository can't set `denyInsteadOfPrompting`. With this pair, the turn ends after 20 calls in a row are blocked by the classifier or refused by a safety check.